**Q: One plugin in our synced marketplace failed with `Plugin contains a top-level bin/ directory`. Did the whole sync fail? Could I get around it by uploading the plugin directly?**

The whole sync didn't fail. On marketplace sync, organization sync rejects only the plugin with the top-level `bin/` directory and syncs the rest of the marketplace.

Uploading won't get around it. By default, claude.ai rejects any plugin distributed through organization settings that has a top-level `bin/` directory, whether it arrives by marketplace sync or by direct upload to **Plugins & skills** or **Plugins** in **Organization settings**. The error message begins with `Plugin contains a top-level bin/ directory`. Remove that directory from the plugin and move the executables elsewhere, such as `scripts/`.